**An older blog post says to buy a Priority Tier commitment from Anthropic before a big traffic event. I can't find where to order one. Am I missing a button?**

No button is missing: that advice is out of date. Priority Tier capacity commitments on the Claude API are no longer available for purchase, and service tiers are marked legacy.

Organizations that already hold a commitment can keep using Priority Tier, the tier prioritized over all other requests, through their contract end date. Without one, your requests run on the Standard tier, which is the default and has best-effort availability. If your event needs guaranteed capacity, contact sales at https://claude.com/contact-sales.